A data analyst is about to let a coding assistant launch paid evaluation runs for her. She needs those runs to know her credentials and which model to call.

For live runs of the support-desk example in the GitHub repository anthropics/single-agent-loop-kit, the runbook has her set two environment variables in the terminal where the Anthropic SDK's virtual environment is active:

```bash
export ANTHROPIC_API_KEY=<your key>
export KIT_MODEL=<the Claude model id you use>
```

`ANTHROPIC_API_KEY` gives the SDK a credential, and any credential the Anthropic SDK can find works in place of the key. `KIT_MODEL` picks the Claude model. She then starts Claude Code by typing `claude` in that same terminal. Starting it there matters because the eval runs that Claude Code launches then see the virtual environment and both variables.